A firm deciding whether to run a finance agent inside Claude Cowork or behind its own workflow engine does not have to choose between two different versions of the agent's instructions. The Cowork plugin and the deployment through the Claude Managed Agents API share the same system prompt and the same skills. This two-route design covers all the content in Claude for Financial Services, Anthropic's GitHub repository `anthropics/financial-services`.